# Code review: a tool-call logger for the TypeScript Agent SDK

The submitted function prints a line for several built-in tool calls, given the tool's name and input.

```typescript
function describeCall(toolName: string, input: any): string {
  switch (toolName) {
    case "ListMcpResources":
      return `listing resources on ${input.server}`;
    case "ReadMcpResource":
      return `reading ${input.uri}`;
    case "TodoWrite":
      return `${input.todos.filter((t: any) => t.status === "deleted").length} deleted`;
    case "ExitPlanMode":
      return `granted: ${JSON.stringify(input.allowedPrompts)}`;
    default:
      return toolName;
  }
}
```

**The two MCP cases never match.** The tools are named `ListMcpResourcesTool` and `ReadMcpResourceTool`. The suffix `Tool` is absent only from their input types, `ListMcpResourcesInput` and `ReadMcpResourceInput`.

**`server` needs different handling in each.** `ListMcpResourcesTool` lists the MCP resources available from connected servers, and its `server` string is optional, so the message can print `undefined`. `ReadMcpResourceTool` reads one specific resource and requires both `server` and `uri`, so log both.

**The `TodoWrite` count is always zero.** This tool creates and manages a structured task list for tracking progress. Each `todos` item has `content`, `status` and `activeForm`, and `status` is limited to `"pending"`, `"in_progress"` and `"completed"`. The case also runs only in sessions that have the tool. From SDK v0.3.268 (Claude Code v2.1.268), that means Claude Opus 4.7, Claude Sonnet 4.6, Claude Haiku 4.5, an earlier model, or an opt-in, together with `CLAUDE_CODE_ENABLE_TASKS=0`.

**"granted" is false.** Claude Code ignores the deprecated `allowedPrompts` array of `{ tool: "Bash", prompt: string }` and accepts it only to keep existing callers and transcripts valid. Its role of requesting prompt-based Bash permissions for carrying out the plan applied before v2.1.205. Log that plan mode ended and drop the field.